A teaching assistant is asked to produce a clean handout from the professor's scribbled linear algebra lecture. He starts retyping the matrices into a Claude chat, row by row, and realizes this is the very chore he hoped to skip.

Retyping isn't needed, because Claude can process visual content. The context Claude requires for creating custom course materials is uploaded photos of handwritten notes or equations, or any relevant existing course materials. He can photograph the professor's pages and upload them as JPEG images, then add the class syllabus as a PDF. Files go in through the (+) button in the chat bar or by drag and drop. With the uploads in place, he describes the handout he wants, and Claude translates the handwritten notation into the LaTeX typesetting format.